After trimming the list of sites its agents may read, a camping-gear retailer faces two cases on the same morning. A new tent-comparison agent names a review site that was dropped from the list. An older boot-fitting agent, saved months ago, names the same site.

Self-hosted Claude Managed Agents treats these differently. The server-wide `web_tools` limits are `web_tools.allowed_domains`, `web_tools.blocked_domains` and `web_tools.max_content_tokens`. The server refuses to save an agent that conflicts with them, such as one that lists a domain the operator doesn't allow, so the tent-comparison agent can't be saved until the review site is removed from it or added to the allowed domains.

The boot-fitting agent already exists, so fixing it falls to the team: update it to match the limits before starting any sessions with it.